Linked Azure subscriptions cover a single platform, Claude in Microsoft Foundry. Linking one to an Anthropic organization proves that the organization administers the subscription, which lets programs it has been approved for apply there, provided the platform offers them. One case takes a different route. A company whose own customers use Claude through its product on Claude in Microsoft Foundry shouldn't link the subscription itself, since its Anthropic account team links the company's Foundry organization instead.